A sports statistics site defined a player lookup tool with no special options. Now the developer wants Python scripts in Claude's sandbox to use it too, while keeping ordinary calls available. On the Claude API, the tool's `allowed_callers` array governs this, and it accepts any combination of caller values.

`"direct"` means the model can call the tool directly in a `tool_use` block. It is the default when `allowed_callers` is omitted, so the lookup tool currently has only that route. `"code_execution_20260120"` means code running inside a `code_execution_20260120` or later sandbox can call the tool, a capability called programmatic tool calling.

Listing both gives the site what it wants:

```json
"allowed_callers": ["direct", "code_execution_20260120"]
```

If the lookup tool has `strict: true`, that must go first, since a strict user-defined tool can't list a code execution caller.